SCIM groups, which carry `source_type: "scim"` in the Claude Enterprise Admin API, are owned by the identity provider that provisioned them. The API lets a caller read them and refuses three kinds of change with a 400 response: a rename, a deletion, and any change to the group's membership. Groups that the enterprise created itself, shown as `source_type: "direct"`, do not have this restriction.